# How to expose a skill directory as MCP resources

These steps follow SEP-2640, the MCP Skills Extension (created 2026-04-23, status Final; the current MCP specification is authoritative for anything changed since). The example is an Agent Skill named `pdf-processing`:

```
pdf-processing/
  SKILL.md
  references/FORMS.md
  scripts/extract.py
```

**1. Create one resource per file.** A skill is not served as a single bundle: each file is its own MCP resource. Your server SHOULD use the `skill://` scheme in the form `skill://<skill-path>/<file-path>`, where the skill path locates the directory and the file path is relative to its root.

```
skill://pdf-processing/SKILL.md
skill://pdf-processing/references/FORMS.md
skill://pdf-processing/scripts/extract.py
```

**2. Check the two fixed addresses.** The required `SKILL.md` is always at `skill://<skill-path>/SKILL.md`. Removing the `/SKILL.md` suffix gives the root directory, here `skill://pdf-processing`. The root URI has no trailing slash.

**3. Fill in metadata for the `SKILL.md` resource.** All three settings are SHOULD-level:

| Resource field | Value |
| - | - |
| `mimeType` | `text/markdown` |
| `name` | the `name` field of the YAML frontmatter (`pdf-processing`) |
| `description` | the `description` field of the YAML frontmatter |

**4. Type the remaining files by content.** `text/markdown` is not a blanket value for the whole skill. Each supporting file, such as `scripts/extract.py`, gets the `mimeType` that suits what it contains.

**5. Optionally surface more frontmatter.** If `SKILL.md` declares fields beyond `name` and `description`, your server MAY expose them in the resource's `_meta` object. Keys placed there for skill resources SHOULD start with the reverse-domain prefix `io.modelcontextprotocol.skills/`.